**Using a gcloud token to inspect an environment's work queue**

An access token printed by `gcloud auth application-default print-access-token` authorizes the following request for an environment's work queue statistics:

```bash
curl https://claude.googleapis.com/v1/projects/$ANTHROPIC_GOOGLE_CLOUD_PROJECT/locations/global/workspaces/$ANTHROPIC_GOOGLE_CLOUD_WORKSPACE_ID/invoke/v1/environments/$ENVIRONMENT_ID/work/stats \
    -H 'anthropic-version: 2026-10-21' \
    -H 'anthropic-beta: managed-agents-2026-04-01' \
    -H "Authorization: Bearer $(gcloud auth application-default print-access-token)"
```

Three variables fill the path: `ANTHROPIC_GOOGLE_CLOUD_PROJECT`, `ANTHROPIC_GOOGLE_CLOUD_WORKSPACE_ID` and `ENVIRONMENT_ID`. The headers set the version to `2026-10-21` and the beta to `managed-agents-2026-04-01`. This is how the Claude API's beta Get Queue Statistics endpoint is called on Google Cloud (Anthropic managed).